**No install step for a deployed remote MCP server**

Nothing has to be installed by the people who use a remote streamable-HTTP MCP server. After deployment, a user connects by adding the URL itself, whether with a command in Claude Code or through the settings of Claude Desktop and Claude.ai. This guidance appears under "Connect users" in `remote-http-scaffold.md`, a reference file of the `build-mcp-server` skill in the `mcp-server-dev` plugin, which lives in the GitHub repository `anthropics/claude-plugins-official`.